**Could someone show me a curl command for registering a CA certificate on a Claude API tunnel?**

This call goes to the Create Tunnel Certificate endpoint of the Tunnels API:

```bash
curl https://api.anthropic.com/v1/tunnels/$TUNNEL_ID/certificates \
    -H 'Content-Type: application/json' \
    -H 'anthropic-version: 2026-10-21' \
    -H 'anthropic-beta: mcp-tunnels-2026-06-22' \
    -H "Authorization: Bearer $ANTHROPIC_API_KEY" \
    -d '{
          "ca_certificate_pem": "ca_certificate_pem"
        }'
```

Set `TUNNEL_ID` to your tunnel's ID (`tnl_...`) and `ANTHROPIC_API_KEY` to your API key. Replace the placeholder value of `ca_certificate_pem` with the PEM text of exactly one public CA certificate, with no private-key material and no larger than 8KB. Keep the `anthropic-beta` line, because the Tunnels API is in research preview and requires it. The API may also change without a deprecation period.